A professor who supervises eight students in a consumer protection clinic is preparing for the change of cohort. He wants a single overview of which matters are changing hands and who is passing each to whom, without opening every case file in turn.

The legal-clinic plugin (Claude for Law School Clinics) in Anthropic's claude-for-legal GitHub repository gives him that overview in `_summary.md`. Each semester folder in the plugin's `handoffs/` directory contains this file, a cross-case rollup of what transitions and from whom to whom. Beside it sits one `[case-id].md` handoff memo for each active case.

```
handoffs/
└── 2026-spring/
    ├── _summary.md
    ├── [case-id].md
    └── ...
```

He reads `_summary.md` for the picture across all cases and opens an individual memo when he needs the detail on one. Both come from running `/legal-clinic:semester-handoff`.